Getting from opinions about Claude models to a score takes six steps. First pick what will grade each field, then design the cases (inputs paired with expected answers), and write those expected answers down. Next prepare the LLM judge, a second model that checks answers, for the field that holds free text. After that, run the models and grade their output, and finally grade a sample by hand before relying on the judge. Claude Academy's Introduction to Evals course teaches this sequence as building a minimum viable eval.